Specific products, each named and paired with specific numbers, are what a business owner should find in a sales brief from Claude. Assumptions about a product category are ruled out as a basis for it, and the business's real sales records are used instead. These two requirements belong to the content-strategy skill in Anthropic's Small Business plugin, and they continued to hold after the skill gained Shopify and Stripe as inputs.